**Q: Can I stop company laptops from running Claude Code against providers we haven't chosen?**

Yes. Set the `allowedProviders` key in endpoint-managed settings, and it limits which API providers a managed machine may use. The key requires Claude Code v2.1.285 or later, so check the version that your machines run. This `managed-settings.json` permits Amazon Bedrock and nothing else:

```json
{
  "allowedProviders": ["bedrock"]
}
```

For some endpoints you also need to set an endpoint variable in a managed `env` block. Consider Cowork before deploying the list: with Desktop signed in to claude.ai, a Cowork session running directly on the user's machine counts as `"anthropic"`, and it is refused when that value is omitted from an MDM policy or managed settings file.